**My lead is nervous about letting us iterate on a live agent's prompt in Claude Managed Agents. What's the blast radius of a bad edit?**

It is limited by versioning. An update that changes the agent creates a new immutable version, so sessions already running on the old version aren't broken by it. The sessions exposed to the new prompt are those created afterwards that resolve to the latest version.

If the new system prompt regresses, pin new sessions back to the prior version while you debug. Say the bad edit produced version 9. In the Python SDK:

```python
session = client.beta.sessions.create(
    agent={"type": "agent", "id": agent.id, "version": 8},
    environment_id=environment_id,
)
```

The history is append-only, so version 8 is still there unchanged, and your eventual fix arrives as a new version.